**Code review: redact settings for the self-hosted Agent Proxy**

This change adds two environment variables to Claude Code's self-hosted Agent Proxy, which sends Anthropic a check for requests from sessions. The team's tools send a key as the `api_key` or `api-key` query parameter, or in an `X-Api-Key` header.

```
SELF_HOSTED_AGENT_PROXY_REDACT_HEADERS=Cookie,cookie,X-Api-*
SELF_HOSTED_AGENT_PROXY_REDACT_QUERY_KEYS=api_key,ALT
```

**Blocking: `X-Api-*`.** A prefix that ends in `*` is accepted only by `SELF_HOSTED_AGENT_PROXY_STRIP_HEADERS`. In a redact setting every name has to be written out, so use `X-Api-Key`.

**Blocking: `ALT`.** The proxy refuses to start when the query list holds `x-id`, `uploadType`, `alt`, or `predefinedAcl`. Capitalizing the name doesn't get around this, because the refusal covers any letter case.

**Missing: `api-key`.** Case is ignored when names are matched, but spelling is not. One tool sends the hyphenated form, and each spelling of a query parameter that tools send needs its own entry.

**Minor: `Cookie,cookie`.** Header names match in any letter case, so the second entry is redundant. The comma-separated format is correct.

Suggested version:

```
SELF_HOSTED_AGENT_PROXY_REDACT_HEADERS=Cookie,X-Api-Key
SELF_HOSTED_AGENT_PROXY_REDACT_QUERY_KEYS=api_key,api-key
```

**A note on scope.** With the header setting, Anthropic's check shows `redacted-by-agent-proxy` for `Cookie` and `X-Api-Key`. The destination host still receives the real values, and so does the request hook, the optional executable that can block or answer a request before the check. GitHub traffic relayed by the proxy is outside the setting. For a request addressed to one of Anthropic's own hosts, the real header value arrives at Anthropic or at the provider serving that site.